Under `always_ask`, a permission policy in self-hosted Claude Managed Agents, the server denies a `bash` call outright, with no prompt, when the command holds invisible or control characters. The reason is that some of those characters can hide text. Look first for Windows line endings or non-breaking spaces that were pasted in, and have the agent express any such character as an escape sequence.